`&anthropic.BetaManagedAgentsAlwaysAllowPolicyParam{}`, a pointer to an empty struct, is a valid union member in v2 of the Claude API Go SDK (API version `2026-10-21`). The beta struct's sole field was a required `Type` with one possible value, and callers no longer set it. Structs of that kind also have a constructor now, so there are two routes:

```go
// Constructor
anthropic.NewBetaManagedAgentsAlwaysAllowPolicyParam()

// As a union member
OfAlwaysAllow: &anthropic.BetaManagedAgentsAlwaysAllowPolicyParam{}
```